Prior-year tax figures should be confirmed by the user's accountant, and the safe harbor rule that draws on them should always be mentioned in Claude's output. Safe harbor here means the level of total estimated payments that avoids underpayment penalties, measured against either prior-year or current-year tax liability. Both directions are written into tax-season-organizer, a skill in the small-business plugin from Anthropic.